**Worked example: a legacy code migration with Claude Opus 4.7**

Suppose a developer on Claude Code Max needs to migrate legacy code across many files. The choices below follow Anthropic's April 16, 2026 guidance for Claude Code.

*Judging the fit.* Anthropic said Opus 4.7 performs better on long-running tasks than prior models. It listed complex multi-file changes among the jobs where supervision used to be the bottleneck, alongside ambiguous debugging, code review across a service and multi-step agentic work. A migration touching many files matches that description.

*Picking the effort level.* The developer keeps effort at xhigh. Anthropic recommends that level for most coding and agentic work, and names migrating legacy code as an intelligence-sensitive task suited to it, together with designing APIs and schemas and reviewing large codebases. On a long agentic run, xhigh offers strong autonomy and intelligence without the runaway token usage that the max level can produce.

*Writing the first turn.* The developer delegates as though to a capable engineer and does not steer line by line. The opening message covers four things:

- the intent behind the migration
- the constraints it must respect
- the acceptance criteria that define completion
- the locations of the relevant files

Spreading a vague request over many turns would, according to Anthropic, tend to reduce token efficiency and sometimes overall quality.

*Deciding on auto mode.* With full context supplied up front and a long run ahead, the task is the kind Anthropic calls an especially good fit for auto mode. The condition is that the developer trusts the model to execute safely without frequent check-ins; if so, auto mode cuts cycle time. As of April 16, 2026, it was available in research preview for Claude Code Max users, and pressing Shift+Tab toggled it on.